An **ID token signing algorithm** switch in the Claude Console, from ES256 to RS256 or back, applies to two flows in Sign in with Claude (beta): sign-ins and refreshes. Two things stay as they were. The `sub` value in the ID token doesn't change, and refresh tokens already issued aren't revoked.